**Q: Can I browse my older Claude Code conversations without leaving the `claude agents` screen?**

Yes, by typing `/resume` with nothing after it into agent view's input:

```
/resume
```

Claude Code v2.1.212 added this. A bare `/resume` typed in agent view opened a picker of past sessions. The picker was scoped to the repository that you opened agent view from, so run `claude agents` from the repository whose past sessions you want to see.

Agent view is the single screen for dispatching and watching Claude Code background sessions. It is in research preview, so its interface and keyboard shortcuts may change.